Tomasz manages a family auto repair garage. He has read that Anthropic's Small Business plugin lets nothing send, post or get paid without the owner's say-so, so he expects to be stopped for approval midway through his recurring report. No such prompt comes between its two steps, and he wonders whether something was skipped.

Nothing was. The report-pack skill runs `report-builder`, which produces the report, and then `business-pulse`, which adds a snapshot of the business for the same period. It places no approval gate between them because both steps are read-only. Nothing is sent, posted or written to a ledger, which leaves the owner nothing to approve.

The gate Tomasz will meet is a separate one: a brand-new pack gets a single spec confirmation from the owner before it first runs.